A data engineer runs some Claude workloads as hosted agent sessions and others as plain request loops. Her query for all tool activity per session silently drops half the rows, and she suspects a broken exporter.

The gap is expected behavior of Claude's OpenTelemetry tool spans. `anthropic.session.id` holds the Managed Agents session ID, and it is absent for any tool use outside such a session, for example on the Messages API or in the Anthropic SDK's Messages tool runner. Those rows have no session to report.

The thread attribute is narrower. On tool spans, `anthropic.session.thread.id`, the session thread ID, appears only on the SDK spans of the session tool runner, and it is absent when the tool use happens on the primary thread. Her query should treat both attributes as optional.